One good photograph came out of the youth soccer club's final match, and Amara, who handles the club's announcements, wants to post it in several places. Each place calls for a different shape, and the original fits none of them.

Adapting assets for different channels is a key capability of Adobe for Claude, according to the Adobe plugin's listing in the Claude marketplace. It resizes and crops images for social platforms and other formats, and the finished assets can then be downloaded and shared. The order of work follows from that. Amara describes in her Claude conversation which formats she needs, the photograph is resized and cropped for them, and she downloads and shares the finished versions. The listing's mention of "other formats" means the capability is not limited to social platforms.